**Primary Endpoint Measurement in Section 8.1**

Primary Endpoint Measurement is the first part of Section 8.1 (Efficacy Assessments) in protocols written with the clinical-trial-protocol skill from Anthropic's anthropics/healthcare repository. According to the skill, it should describe the measurement procedure and the instrument or scale, with name, range and clinically meaningful difference, adding a validation reference and domains for a validated scale. It also covers timing per the Schedule of Activities, the person performing the assessment (trained investigator, blinded assessor, central reader or participant self-report), standardization (training, quality control, calibration for devices) and data collection (source documents, eCRF entry).